Worried that a bad settings edit could reach real users, the developer of a law office's case-calendar assistant wants to see the edited configuration start up before any new container accepts questions from Claude.

The no-gap Docker Compose change for an MCP tunnel in Claude Enterprise is ordered that way. It runs a second Compose project next to the first on one host, and the new project's proxy starts alone. In the install's deployment directory, record the names and start it:

```bash
OLD=$(docker compose config | sed -n 's/^name: //p'); NEW=mcp-tunnel-$(date +%s)
docker compose -p "$NEW" up -d mcp-proxy && sleep 5 && docker compose -p "$NEW" logs mcp-proxy
```

Look for `mcp-proxy listening` in the output. Start the new tunnel client only after that line appears, since members' calls can reach the new project once its client connects. If the line is missing, run `docker compose -p "${NEW:?}" down` and undo or correct the edit immediately.